**Two pieces of usage, two sources for the tag value**

Picture a project tagged `CC-4410` and a Cowork session outside any project tagged `CC-5120`, both under the key `cost_code`. Work in the project is charged to `CC-4410`, since the project supplies the value there. Work in the session is charged to `CC-5120`, since the session supplies its own. Eligible Claude Enterprise organizations get this attribution from the beta Usage and Cost Analytics API report with chat and session tags.